**What goes in the proxy config for a local MCP tunnel test?**

MCP tunnels on Claude Platform (research preview) let Claude call a private MCP server through a proxy and cloudflared. For the Docker Compose quickstart, save this as `config/mcp-proxy.yaml`, using the domain from your tunnel's **Connection** section in the Claude Console:

```yaml
listen_addr: ":8080"
tunnel_domain: abcd1234.tunnel.anthropic.com
tls:
  cert_file: /data/tls.crt
  key_file: /data/tls.key
routes:
  echo: http://hello-mcp:9000
```

`listen_addr` puts the proxy on port 8080, and `tunnel_domain` names your tunnel's domain. The two `tls` entries locate the server certificate and its key inside the container. `routes` is a map, and its single entry points `echo` at the sample MCP server, `hello-mcp`, on port 9000.